The maintainers of an open-source web framework have extra budget for their pull-request agent. They are debating whether to spend it on a stronger model that the agent can call for advice, or simply on a higher effort level.

Anthropic tested the first option, the advisor tool (beta), on an internal agentic-coding benchmark. Claude Opus 5.5 at `high` ran the loop as executor with a Claude Fable 5.1 advisor, which it consulted about 1.4 times per attempt. The pairing scored 90.1%, a gain of 1.7 points over the executor alone at the same effort, and at the edge of run-to-run noise. Each attempt cost $2.92, about 2.1 times as much.

That point sits about on Claude Opus 5.5's own effort curve, meaning the advisor bought roughly what more effort does. The maintainers should sweep effort first and adopt the pairing only if it beats that curve.